Opening a valuation workbook drafted by Claude, an investment banking vice president searches the tabs for the grids that show how the share value shifts when assumptions change. He finds only two tabs and assumes something is missing.

The layout is deliberate. The dcf-model skill in Anthropic's anthropics/financial-services repository tells Claude to create two sheets. The one named DCF holds the main discounted cash flow valuation model. The one named WACC holds the cost of capital calculation, the weighted average cost of capital.

The grids he wants are the sensitivity tables, and the skill marks their placement as critical: they go at the bottom of the DCF sheet, not on a separate sheet. Its stated reason is that this keeps all valuation outputs together. He should scroll to the end of the DCF sheet to find them.